A freelance developer in Lisbon is building a small application that answers questions about current events, and she has noticed that her coding assistant needs some way to reach what is on the web today. She works in Claude Code and wants an add-on for live web data.

Tavily is a plugin listed in the Claude marketplace for this purpose. Its listing describes it as a way to "build AI applications with real-time web data using Tavily's search, extract, crawl, and research APIs." Inside Claude Code, the plugin supplies real-time web intelligence through a suite of skills for search, extraction, crawling and research. These skills are powered by the Tavily CLI, the command-line tool that she authenticates with after installing the plugin.